For a used-car buying guide, most delegated jobs are spec lookups, but an occasional reliability analysis needs the main agent's full strength. The developer registered a second, identical agent by hand just to have an ID for the hard jobs.

That duplicate is unnecessary in Claude Managed Agents (beta). The `subagents.predefined_agents` list of a `multiagent_20261001` block, which names the agents the lead can delegate to, accepts two entry forms side by side. An agent ID such as `worker.id` refers to another agent, which runs on its own `model`, `system` and `tools`. The object `{"type": "self"}` stands for a copy of the lead: same model, system prompt and tools, without the ability to delegate further.

```python
multiagent={"type": "multiagent_20261001",
            "subagents": {"type": "enabled", "predefined_agents": [worker.id, {"type": "self"}]},
            "workflows": {"type": "enabled"}}
```

Pass this to `client.beta.agents.create` in the Python SDK when creating the lead.